An online tea shop owner planning reorders finds two reports in his store that disagree wildly about how many units he sold. He is tempted to use whichever looks right and move on.

The "Absent is not zero" file in Anthropic's Small Business plugin for Claude says one count disagreeing with another is "a finding, not a rounding error." When two endpoints describe the same thing and differ by an order of magnitude, one is measuring something else, and the skill should say which it used and why rather than picking silently. The file's model wording:

"Shopify's inventory report shows far fewer units sold than its sales report, so tracking looks switched off on most variants. I used the sales figures for velocity and the inventory figures only for stock on hand."